**Claude Code shortcuts inside tmux or GNU screen**

*I run Claude Code inside tmux on some machines and GNU screen on others. Which shortcuts should I expect trouble with?*

Watch three combinations, each of which may conflict with something outside Claude Code. Ctrl+B is the prefix key of tmux, the terminal multiplexer; to get it through to Claude Code, press it twice. Ctrl+A plays the same prefix role in GNU screen. Ctrl+Z is the Unix process-suspend key, associated with the SIGTSTP signal.

None of the three is on Claude Code's list of reserved shortcuts that cannot be rebound, a list that includes Ctrl+C and Ctrl+D. They are possible conflicts, so keep them in mind when choosing keys for `~/.claude/keybindings.json`.